**Complete Claude federation rule for a single Idira SWA workload, please.**

Here is one for Workload Identity Federation with Secure Workload Access (SWA):

```json
{
  "name": "swa-prod-my-service-account",
  "issuer_id": "fdis_...",
  "match": {
    "subject_prefix": "spiffe://prod.example.com/k8s-nodegroup/ns/my-namespace/sa/my-service-account",
    "audience": "https://api.anthropic.com"
  },
  "target": {
    "type": "service_account",
    "service_account_id": "svac_..."
  },
  "workspace_id": "wrkspc_...",
  "oauth_scope": "workspace:developer",
  "token_lifetime_seconds": 600
}
```

The `match` block limits access to your workload alone: `subject_prefix` holds the full SPIFFE ID, and `audience` is `https://api.anthropic.com`. Under `target`, name the Anthropic service account that the workload acts as. Replace the `fdis_`, `svac_` and `wrkspc_` placeholders with your issuer, service account and workspace IDs. This example sets the scope to `workspace:developer` and the token lifetime to 600 seconds.